**Error body of the Claude Enterprise Admin API**

The error body returned by the Claude Enterprise Admin API has this shape:

```json
{"type": "error", "error": {"type": "<error_type>", "message": "..."}, "request_id": "req_..."}
```

The nested `error.type` depends on the HTTP status, and `message` holds the text of the error. The top-level `request_id` is always present and is the value to quote when contacting support. The API is in public beta for organizations on Enterprise plans with usage credits enabled.